**What happens when a Slack channel has its own instructions for Claude Tag**

Writing instructions for a single channel does not remove the ones set higher up. Claude Tag, the Claude participant in Slack, receives the text from every level joined together, starting with the organization-wide Slack page, continuing with the paired workspace, and ending with the channel. Whatever the channel says is appended to the rest. This is the top-down concatenation of custom instructions.